**Inherited a self-hosted Claude Managed Agents deployment with no handover notes. How many config files am I hunting for, and where do they live?**

One. The server reads its settings from a single YAML file, and the location depends on how it was deployed.

- **Docker Compose:** look for `compose.config.yaml` in the extracted archive, in the same directory as `docker-compose.yml`.
- **Kubernetes:** the file is the `server.config` value of the server Helm chart, and you edit it in your values file.

To learn what the keys mean, open `cma-server.example.yaml` at the top of the archive, which annotates the common ones. Credentials are separate: they never go in the settings file, and the server reads them from environment variables or from the identity your cloud attaches to the host.